**Editing the policy of a Zoom Phone call queue**

Adding, updating and removing a policy subsetting on a Zoom Phone call queue all use one path, `/phone/call_queues/{callQueueId}/policies/{policyType}`, so the HTTP method decides the action. According to the Zoom plugin's Phone API reference in Anthropic's knowledge-work-plugins repository, an addition is a POST named `addCQPolicySubSetting`, an update is a PATCH named `updateCQPolicySubSetting`, and a removal is a DELETE named `removeCQPolicySubSetting`.